`TeammateIdle` is a Claude Code hook event that runs when a teammate in an agent team has finished its turn and is about to go idle. A hook on this event has two ways to keep the teammate working. It can exit with code 2, in which case whatever it wrote to stderr reaches the teammate as feedback. It can instead return JSON with `decision` set to `"block"`, and the teammate then receives the text in `reason`:

```json
{"decision": "block", "reason": "..."}
```

The block doesn't hold if another `TeammateIdle` hook returns `"continue": false`.